**Choosing among AWS options when you need agent traces**

*Our infrastructure is all AWS. I see Claude Platform on AWS, Amazon Bedrock and a bedrock-runtime variant. Does the choice affect what OpenTelemetry can trace?*

It does if you use Managed Agents. Claude Platform on AWS supports OpenTelemetry tracing for both the Messages API and Managed Agents. Amazon Bedrock and Amazon Bedrock (bedrock-runtime) list support for the Messages API and nothing for Managed Agents. For Messages API requests, any of the three works, and all Claude models are covered on each. For traces of Managed Agents sessions, Claude Platform on AWS is the only one of the three AWS offerings where that tracing is listed as available.